**Preparing a Google Kubernetes Engine cluster for agent sessions**

Tomás manages a GKE cluster for an online retailer and wants it to host self-hosted Claude Managed Agents sandboxes. He has been hunting for controller manifests to apply by hand.

On GKE the Agent Sandbox controller, which manages the sandbox pods, comes as an add-on. He enables it with one command:

```sh
gcloud beta container clusters update CLUSTER --enable-agent-sandbox
```

Next he adds a GKE Sandbox node pool with `--sandbox type=gvisor`, since each session runs in a gVisor pod. On Autopilot that step falls away, because the pool is provisioned automatically.

The add-on serves the API version `v1alpha1`, `v1beta1` or both, depending on the GKE version, and the Helm chart `cma-sandboxes` asks the cluster which. The chart works with the add-on of GKE 1.35, 1.36 and 1.37, and the cluster must also enforce NetworkPolicy.